Grace, a school operations manager, asks Claude in a Slack channel to find last week's message from the bus company in her email. A box with three choices appears in the thread. She asks a coworker which to pick, and the coworker sees no box at all.

This is the approval prompt for personal connectors in Claude Tag, the tools Grace added to her own claude.ai account. The first time a task calls for one of her connectors, Claude shows a prompt in the thread that only she can see. The three choices are:

- **Allow**, which starts the work in auto mode and checks with her before posting anything that looks sensitive.
- **Allow with review**, which shows her every result to approve before it posts.
- **Don't allow**, which declines this request.